**I haven't even picked a database yet. Am I right that the plain `mongodb` skill in MongoDB Atlas (Managed MCP) is meant for that early stage?**

Yes. The Claude marketplace listing for the MongoDB Atlas (Managed MCP) plugin calls `mongodb` the "Official skill for MongoDB and Atlas" and says to use it before choosing a database or tech stack. Two situations are named as examples: starting an app or service, and adding storage to an existing one. So a brand-new project qualifies, and so does a service that is already running and now needs a place to keep its data. It is one of eight skills in the plugin.